**Decision Guide: Which Cyber Verification Program Rules Apply to You?**

Anthropic's Cyber Verification Program (CVP) sets security requirements by Access Level. A customer must meet and maintain the requirements of each level it holds, for its Approved Users (the people approved to use the grant) as well as its Granted Workspaces.

**Are you applying as an individual?** Defense Access is the only level open to you. You alone may use the access, so shared sign-ins, shared sessions, and browser extensions or proxy tools that expose the session to others are out. Consider the data terms before relying on the grant: all traffic under it is retained and monitored, and zero data retention is not available. From the All Access Levels list, Incident Reporting, Cooperation, and Ongoing Review apply to you.

**Are you an organization with Defense Access?** This level sets no default limit on the number of Approved Users.

**Are you an organization with Red Team Access?** Plan to have the strong controls ready at the start. All Approved Users and all workloads must authenticate with short-lived credentials issued and managed by the native identity service of each deployment platform in use. Defense Access has a December 15, 2026 Cutoff Date and an interim allowance for API keys, but the Red Team requirements state neither.

Red Team Access also requires phishing-resistant MFA (a FIDO2/WebAuthn security key, a passkey, or a smartcard/PIV) from the time of access, with email magic-link sign-in disabled. It must protect:

- accounts that can sign in to the Granted Workspace or hold its credentials
- Approved Users' accounts at your identity provider
- AWS, Google Cloud, or Azure identities that can call the model
- administrative access to anything that issues or stores model credentials
- any virtual desktop or enclave used to meet the requirements